**Storing a Zoom recording in S3 with metadata**

A Zoom recording stored in S3 can carry its context as object metadata under the keys `meeting-uuid`, `file-type` and `recording-start`, with `ContentType` set from the file extension. Large files go up by multipart upload, and the code waits on `upload.done()` before returning. The partner-built Zoom plugin in anthropics/knowledge-work-plugins does this in its Recording Download Pipeline by streaming the download into the `Upload` class, with these imports:

```javascript
const { S3Client, PutObjectCommand } = require('@aws-sdk/client-s3');
const { Upload } = require('@aws-sdk/lib-storage');

const s3 = new S3Client({ region: 'us-east-1' });
```